An app that measures a conversation's size before sending it to a model with preserved thinking, such as `claude-opus-5-6`, can hit a 400 error at the measuring step. One example is an app that adds a `system` prompt on the third turn, which alters what precedes the earlier thinking blocks. The error reads "The block is bound to a different conversation," exactly as it does for a Messages request. On the Claude API, token counting can return it whenever a thinking block fails the prefix check, and repeating the unchanged request can't work because the history still holds the change.